**`artifact_type_whiteboard_enabled` and `artifact_type_sheets_enabled`**

These two update types appear in `ClaudeOrganizationSettingsUpdated` activities from Anthropic's Compliance API (`GET /v1/compliance/activities`). `artifact_type_whiteboard_enabled` records a change to the setting that lets members create Whiteboards, and `artifact_type_sheets_enabled` records a change to the setting that lets members create Sheets. Whiteboards and Sheets are each one of Anthropic's built-in Artifact types. Both updates use optional, nullable booleans for `current_value` and `previous_value`.

```json
{
  "type": "artifact_type_sheets_enabled",
  "current_value": true,
  "previous_value": false
}
```